**`type`, `backend`, `metadata`, `archived_at` and `resource_arn` in a sample Bedrock memory store**

`type`, `backend`, `metadata`, `archived_at` and `resource_arn` are fields in Anthropic's example response for the beta Retrieve a Memory Store endpoint on Amazon Bedrock, which returns a Managed Agents memory store, a named container for agent memories. There `type` is `"memory_store"`, `backend` is `{"type": "managed"}`, `metadata` is an empty object, and the remaining two are `null`. An excerpt:

```json
{
  "archived_at": null,
  "backend": {
    "type": "managed"
  },
  "metadata": {},
  "resource_arn": null,
  "type": "memory_store"
}
```